The Claude Cookbook's metaprompt recipe generates a first draft prompt for developers who do not yet have one. It matters because Anthropic's prompt engineering guide takes an existing draft for granted: the guide is about improving a prompt, so a prompt has to exist first. The draft is one of three assumed starting points, next to clearly defined success criteria and ways to test against them empirically. The recipe is offered as a prompt generator notebook.